A Claude API key that the Claude API rejects keeps a self-hosted Claude Managed Agents server from reporting ready. On the Docker Compose stack, the repair is to fix `ANTHROPIC_API_KEY` in `.env`, clear any shell value of that variable, and rerun Compose:

```bash
docker compose up -d
```

The readiness answer identifies this problem precisely. It says `not_ready`, and the check marked with the state `failed` is the one named `upstream`.